# Troubleshooting: type mismatches on activity analytics calls in the Anthropic Go SDK

**Applies to:** beta `List` methods under `client.Beta.Organization.Analytics` in `anthropic-sdk-go`.

**Symptom:** the Go compiler rejects an argument to `List`, or refuses to assign the result to a variable.

**Cause 1: the two project methods were mixed.** `Analytics.Projects.List` expects `anthropic.BetaOrganizationAnalyticsProjectListParams` and pages through `anthropic.BetaAnalyticsSessionProjectActivity` from GET /v1/organizations/analytics/projects. `Analytics.Apps.Chat.Projects.List` is a separate method. It expects `anthropic.BetaOrganizationAnalyticsAppChatProjectListParams` and pages through `anthropic.BetaAnalyticsProjectActivity` from GET /v1/organizations/analytics/apps/chat/projects. Neither method accepts the other's params type.

**Cause 2: a type name was written in the plural.** These resources have plural names, but their params and item types use the singular noun.

| Method | Params type (`anthropic.`) | Item type (`anthropic.`) | GET path |
|---|---|---|---|
| `Connectors.List` | `BetaOrganizationAnalyticsConnectorListParams` | `BetaAnalyticsConnectorActivity` | /v1/organizations/analytics/connectors |
| `Plugins.List` | `BetaOrganizationAnalyticsPluginListParams` | `BetaAnalyticsPluginActivity` | /v1/organizations/analytics/plugins |
| `Skills.List` | `BetaOrganizationAnalyticsSkillListParams` | `BetaAnalyticsSkillActivity` | /v1/organizations/analytics/skills |
| `Artifacts.List` | `BetaOrganizationAnalyticsArtifactListParams` | `BetaAnalyticsArtifactActivity` | /v1/organizations/analytics/artifacts |

**Cause 3: the wrong pagination wrapper was declared.** A wrapper is the generic type that carries a page of items. Every method above returns `*pagination.PageCursor[...]`, as do the `List` methods of Summaries and Users. Code copied from a Usage, Cost, UsageReport, UserUsageReport or CostReport call will carry `*pagination.ReportPageCursor[...]`, which is the type those five return.

**Fix:** align params, wrapper and item with the method. With `client` as the SDK client, `ctx` as a `context.Context` and `query` as an `anthropic.BetaOrganizationAnalyticsSkillListParams`:

```go
var page *pagination.PageCursor[anthropic.BetaAnalyticsSkillActivity]
var err error
page, err = client.Beta.Organization.Analytics.Skills.List(ctx, query)
```